**Q: Which load balancer defaults should I override on the Claude apps gateway Ingress on EKS to tighten access and TLS?**

Override two of them, both through annotations on the Ingress managed by the AWS Load Balancer Controller:

```yaml
alb.ingress.kubernetes.io/inbound-cidrs: <your-corporate-cidr>
alb.ingress.kubernetes.io/ssl-policy: ELBSecurityPolicy-TLS13-1-2-2021-06
```

The first concerns who can connect. The frontend security group that the controller manages defaults to `0.0.0.0/0`, and `inbound-cidrs` replaces that with your corporate network's range so that only that network is admitted.

The second concerns TLS versions. Without `ssl-policy`, the HTTPS listener falls back to the legacy default policy, which accepts TLS 1.0 and 1.1. Naming `ELBSecurityPolicy-TLS13-1-2-2021-06` prevents that fallback.